**I registered our desktop client app in Entra for the remote Microsoft 365 connector (Claude Desktop on 3P). Which API permission does it need?**

It needs the delegated `access_as_user` permission on Anthropic's connector app. Open your desktop client app's registration and go to **API permissions → Add a permission → APIs my organization uses**. Search for `Anthropic`, or paste the connector app ID, `07c030f6-5743-41b7-ba00-0a6e85f37c17`. FedRAMP and GovCloud deployments have a different ID, available from your Anthropic representative.

Choose **Delegated permissions → access_as_user** and select **Add permissions**. Finish by selecting **Grant admin consent for** your organization. This comes after a tenant administrator has consented to Anthropic's connector app itself, which is the first step of setup.